A grants specialist at an agency that already uses Claude has months of past conversations he still consults. His agency is considering the desktop version, and he asks whether those chats will come along. The endpoint team has its own question: how to get the software onto staff machines.

Anthropic addressed both points when it announced general availability of Claude for Government on September 30, 2026. Existing customers can move to the desktop application and bring their conversation history with them through an in-app import. For the endpoint team, the application deploys through standard agency MDM (mobile device management) platforms, the tools that agencies use to distribute software to the devices they manage.